A youth soccer league's admin app has a backlog of file chores: revise last season's coach handbook in Word, update the sponsor slides, study the registration spreadsheet, and produce a PDF fixture list. The developer assumes every format supports the same operations.

Anthropic's pre-built Agent Skills in the Claude API cover all four formats, and each has its own stated job:

- `docx` (Word) creates and edits documents, which suits the handbook revision.
- `pptx` (PowerPoint) creates and edits presentations, which suits the sponsor slides.
- `xlsx` (Excel) creates and analyzes spreadsheets, which suits the registration numbers.
- `pdf` generates PDF documents, which suits a new fixture list.

Editing is named for Word and PowerPoint, analysis for Excel, and generation for PDF. A Messages API request enables a Skill by listing its ID under `container.skills`, and it must include the code execution tool.